**The Claude Console and the EFS eligibility list file**

The Claude Console offers no way to download the eligibility list for Enterprise Frontier Safeguards (EFS). A platform that offers EFS to its customers fetches the list with the API instead. For a platform that can't use the API, the Anthropic account team is the alternative: ask them for the list and for each new version. Every version arrives as a CSV file along with that version's ID.